**Q: I'm new to Anthropic's claude-for-legal repo. If a colleague asks me "does our policy cover this?", is policy-monitor the right skill for that kind of question?**

Yes, that phrase is one of the requests the skill is written for. The description of policy-monitor, in the privacy-legal plugin, lists "does our policy cover this", "we want to start doing X — does the policy need updating", "run the policy monitor" and "policy sweep" as occasions to use it.

The description also covers a broader case: a user who wants to find where the privacy policy no longer matches what the team actually does. Questions about something not yet started and questions about existing mismatches both fall within the skill's intended use.